**How to Order a Zoom Video SDK Session on macOS**

These steps follow the Video SDK macOS preflight runbook in the partner-built Zoom plugin for Claude, which is published in Anthropic's knowledge-work-plugins repository. The runbook asks developers to confirm that their app runs its lifecycle in this sequence.

1. Initialize the SDK client or context and register event listeners, the handlers that receive the SDK's callbacks.
2. Generate or fetch the session token from the backend.
3. Join the session and establish the media streams.
4. Handle participant, media and control events while the session is active.

During step 4, apply the runbook's three rules for events and state. Key participant state by user and session IDs. Reconcile subscribe and unsubscribe transitions for each kind of stream, whether video, audio or share. Treat reconnect events and device-change events as first-class state transitions.

When the session is over, leave or end it and release the helper and client resources. Remove the listeners registered in step 1 as well. The runbook gives the reason for that removal: it avoids duplicate callbacks when the user rejoins. Later, before any deployment update, check SDK version compatibility again.

One caution applies to whatever names the implementation uses for these steps. The runbook warns that SDK and API names can drift by version, so validate the current names against the docs or raw docs before release. One of the official documentation pages it lists is `https://developers.zoom.us/docs/video-sdk/macos/`.